**Where the demo agent looks for `prompts/<project_name>/`**

With no `PROJECT_ROOT` environment variable, the search for `prompts/<project_name>/` in the long-horizon coding agent demo starts in whatever directory the process is running in. For a process launched as a subprocess, that directory is the clone of the target repo, such as `/app/workspace/agent-runtime`. LEARNINGS.md in anthropics/riv2025-long-horizon-coding-agent-demo, an archived re:Invent 2025 demo repository, traces this behaviour to one line in `claude_code.py`:

```python
current_dir = os.environ.get('PROJECT_ROOT', os.getcwd())
```